**What would a complete `ant apply` project tree look like?**

*Starting from an empty repo for Claude Managed Agents, and I'd like an example layout with one of each resource.*

Give each resource its own file, grouped by kind:

```
agents/summarizer.md
environments/cloud.yaml
skills/pr-summary/SKILL.md
memory_stores/notes.yaml
vaults/team.yaml
deployments/nightly.md
claude-lock.json
```

Skills are the exception to "one file": a skill is a directory with `SKILL.md` at its root. The environment YAML is the environment create body. Agent and deployment files are Markdown with YAML frontmatter. The vault file describes only the container and never a credential. You don't write `claude-lock.json` yourself; `ant apply` generates it with each resource's ID, and you commit it. Use `ant` 2.18.0 or later, since earlier versions can refuse to apply some agents and deployments.